Student comments at a driving school are labeled by a Python job that already sends Claude a Pydantic class. The call succeeds, yet the developer's log shows the whole response object dumped as one long line, and she has begun slicing that string to dig out the labels.

Her job uses structured outputs on Claude Platform, the feature that makes Claude's response follow a JSON schema supplied in the request. After `client.messages.parse()` runs with a Pydantic model in `output_format`, the classification is read from `response.parsed_output`:

```python
from pydantic import BaseModel

client = Anthropic()


class Classification(BaseModel):
    category: str
    confidence: float
    tags: list[str]
    sentiment: str


response = client.messages.parse(
    model="claude-opus-5-6",
    max_tokens=1024,
    output_format=Classification,
    messages=[{"role": "user", "content": "Classify this feedback: Patient instructor, cramped car."}],
)

print(response.parsed_output)
```

Logging that attribute in place of `response` lets her delete the string slicing from the Python SDK code.